Telling a budget pause from an ordinary wait in Claude Managed Agents takes a look at the session's event list. Fetching the session object will not settle it, since that object carries no `stop_reason`. The field sits on `session.status_idle` events, and the latest one is the one to read; `budget_reached` marks the budget pause. The check is needed because a single webhook type covers budget pauses along with waits for a tool approval, a custom tool result or the next message. That type is `session.status_idled`.